**Plugins asking for tools they had pre-approved in Claude Desktop**

*Q: A plugin I use in Claude Desktop pre-approves its tools, and it used to just run them. Now I get asked. Is the plugin broken?*

Check your organization's settings before suspecting the plugin. Claude Desktop v3.1623.4 (2026-10-22) changed how plugins that the app loads behave when the organization's Claude Code managed settings, such as `managed-settings.json`, set `allowManagedPermissionRulesOnly`. Under that setting, a plugin was made to ask before using the tools it pre-approves.

So if your company has set `allowManagedPermissionRulesOnly` and your app has this change, the prompt is expected, and the plugin's own pre-approval doesn't skip it. Your administrator can confirm whether that key is in the managed settings.